Members of a book club app keep asking its iOS developer which AI helpers are active when they meet over Zoom inside the app. He would like a pop-up that names them and stays away when there is nothing to report.

The Zoom plugin's meeting-sdk reference in anthropics/knowledge-work-plugins has a Swift pattern for this. It checks two AI Companion features through the Zoom Meeting SDK's controller: Smart Summary, which auto-generates a meeting summary, and Smart Recording, which highlights key moments in a recording.

```swift
func showAICompanionInfo() {
    guard let aiController = getAIController() else { return }
    
    var features: [String] = []
    
    if aiController.isFeatureAvailable(.smartSummary) {
        features.append("Meeting Summary")
    }
    if aiController.isFeatureAvailable(.smartRecording) {
        features.append("Smart Recording")
    }
    
    if !features.isEmpty {
        let message = "AI Companion features active: \(features.joined(separator: ", "))"
        showAlert(title: "AI Companion", message: message)
    }
}
```

Each available feature adds its label, "Meeting Summary" or "Smart Recording". The alert titled "AI Companion" lists them and appears only if the list is not empty.